Showing work made in Claude to a wider audience is possible on individual plans, with options that differ. A Free plan user can publish the work for viewing by anyone holding the link, or copy or download it. Subscribers to Pro or Max decide between keeping it to themselves and opening it to anyone with the link. For a design or deck, they have a further route that leaves their conversation private while making the work itself public: publishing it as a public artifact.